**My cleanup script is about to prune old eval output to save disk space. What breaks in the claude-api skill's eval report if it deletes results or traces from a variant?**

Each deletion costs you something different. Remove `results.jsonl` and the report has no data for that variant, because that file is where the per-case scores, perf and tags live.

Remove the `traces/<id>_rep<k>.json` files and you lose the click-through from a case to its transcript. Without the transcript, you can't audit how your Claude app behaved on that case.

Both outputs are expected in every variant, `baseline` included, so exclude them from pruning for any variant that you still want to read or inspect.